**Where `crossSessionInbound` can be set in Claude Code**

`crossSessionInbound`, the Claude Code key that accepts, holds, or refuses messages from other sessions, is valid in all four settings files: user (`~/.claude/settings.json`), project (`.claude/settings.json`), local (`.claude/settings.local.json`), and managed settings that your organization deploys. A project's files work in one direction only. They can block more messages than the managed, `--settings`, or user value blocks, and never fewer. A stricter value in `.claude/settings.local.json` applies even over managed settings and the `--settings` flag.